Clear checkboxes can mean two things in Cowork monitoring on Team and Enterprise plans: nothing was ever saved, or an empty **Content capture** selection was saved, which counts as set. An organization that sees the checkboxes, has no selection saved, and wants the second state goes to **Organization settings > Data and privacy** and saves any other changes first. After that, the button to click under **Monitoring** shows up, labeled **Save with none selected**.